# Pay, performance and workforce analysis in Anthropic's HR Plugin

Part of Anthropic's HR Plugin, found in the `anthropics/knowledge-work-plugins` repository, deals with evaluating people, pay and organizational structure. The work is split between slash commands, which a user invokes explicitly, and skills, which are domain knowledge that Claude applies automatically when it is relevant.

Compensation is handled on both sides. The `/comp-analysis` command analyzes compensation data in three respects: benchmarking, band placement and equity refresh modeling. A user either uploads comp data or describes the company's bands, and the output consists of market comparisons, an analysis of band placement and recommendations for adjustments. The `compensation-benchmarking` skill compares pay with market data at the level of base, equity and total comp.

Performance has its own command. Running `/performance-review` gives a review its structure through self-assessment prompts, a template for the manager's review and preparation for calibration. It also helps shape feedback so that it is specific, actionable and fair.

For the workforce as a whole, the `/people-report` command generates headcount, attrition, diversity or org health reports. The `people-analytics` skill analyzes workforce data, including attrition trends, engagement signals and diversity metrics. Questions about the shape of the organization fall to the `org-planning` skill, whose scope is headcount planning, org design and team structure optimization.

When a question turns from data to company rules, the `/policy-lookup` command applies. It finds and explains policies on matters such as PTO, benefits, expense, travel and remote work.